Aiko is evaluating add-ons for her engineering group. She noticed that one of them claims to record a tool that makes several changes in a single call, yet she couldn't find that tool in her Claude Code 2.1.280 installation.

The add-on is Replay Theater, a Claude Code mod that records Edit, Write and MultiEdit tool calls so that a user can step through them. Claude Code 2.1.280, the version on which the mod was built and tested, has no MultiEdit tool. The mod still handles MultiEdit for builds that have it, giving each edit in the call its own step.

That MultiEdit path is untested, which Aiko should note in her evaluation. The runs that its authors report were a rename across three files, which made 5 edits, and a Write of a new file, which showed as one step.